A marketing operations lead at a software vendor is midway through choosing a new platform for running automated campaigns. He would like to adopt an AI plugin now without having the pending decision make it useless later.

The marketing plugin in Anthropic's GitHub repository anthropics/knowledge-work-plugins treats these platforms as one category, Marketing automation, with the placeholder `~~marketing automation`. HubSpot is the included server, one of the MCP servers (connectors to outside tools) that the plugin's `.mcp.json` file pre-configures. Three other options are listed for the category: Marketo, Pardot and Mailchimp. Plugin files refer to the placeholder rather than to a product, and it stands for whatever tool the user connects in that category. If he picks HubSpot, its server is already included. If he picks Marketo, Pardot or Mailchimp, an MCP server for that platform works in the same category.